Midway through a deal, a managing director changes the argument for the acquisition, and the numbers now need redoing. The integration engineer who wired up the firm's pitch agent has to work out how that request reaches the agent that rebuilds models.

The Pitch Agent managed-agent template in Anthropic's anthropics/financial-services repository handles this with a handoff. To rebuild the model after a thesis change, the orchestrator emits a `handoff_request` for `model-builder`. Something outside then routes that request as a new steering event: either the repository's `scripts/orchestrate.py` or the engineer's own workflow engine. If she routes it with her own engine, `scripts/orchestrate.py` is still the file to read, because it shows the allowlist and payload-validation pattern for these handoffs.